**Q: Where do I remove a customer's EFS eligibility? I can only find an API request described for ZDR.**

That request is the right one. On Claude Platform, removing the eligibility mark for Enterprise Frontier Safeguards (EFS) through the API uses the same request as removing the mark for zero data retention (ZDR).

If you prefer the Claude Console, open the customer's user profile and turn off **EFS eligible**.

Order matters with either route: move the customer's traffic off EFS first, and remove the mark afterward. Skip the removal entirely if your platform will serve that customer with ZDR, because the same mark covers it.